**Writing our upgrade runbook for Claude Mythos 5.2. What belongs at step one, ahead of any code change?**

Step one is confirming that your organization has access to Claude Mythos 5.2. The model is the counterpart to Claude Fable 5.2, with the same capabilities, and it's for organizations verified through Anthropic's verification programs. The Cyber Verification Program is one example of such a program.

Check access to this specific model, even if you're coming from Claude Mythos 5.1, and only then switch the ID:

```python
model = "claude-mythos-5-1"  # Before
model = "claude-mythos-5-2"  # After
```

On Amazon Bedrock, also plan for one breaking change: a failed prefix check returns a 400 error on Claude Mythos 5.2.